**The MCP extension I use is in Beta, and it passed a SEP to get there. That means it's frozen, doesn't it?**

It isn't frozen. Under SEP-3392 (created 2026-09-25), a Model Context Protocol extension does need an Extensions Track SEP to enter Beta, after which its specification lives at `specification/beta/<name>`. Once there, though, any change remains possible, including a breaking one, with Extension Maintainer approval only.

Beta does promise more than Experimental. Real usage is welcome, breaking changes are expected to be rare, and those that happen are documented. If you need behavior that stays fixed within a protocol revision, that guarantee belongs to the Stable stage.